# Cold-Start Setup, Practice-Area Guide and Guardrails Compared

The legal-clinic plugin in Anthropic's claude-for-legal repository has three layers that govern what law students get from its skills. A practice-area guide, written by a supervising attorney with `/legal-clinic:build-guide`, controls only one of them.

| Layer | Scope | How it is set |
|---|---|---|
| Plugin-wide configuration | Supervision style, jurisdiction, practice areas | `/legal-clinic:cold-start-interview` |
| Practice-area guide | One practice area | `/legal-clinic:build-guide` |
| Shared-guardrail baselines | The AI-assisted header, confidence flags and verification prompts on student skills | A guide cannot remove them |

**Setup versus guide.** Because each guide belongs to a single practice area, `build-guide` does not configure the plugin globally. The supervision model, which is a formal queue, configurable flags or lighter-touch, is chosen at cold-start setup. A guide's review gates, which decide what work product the supervisor reviews, refine that model for their practice area without replacing it.

**Fixed versus chosen gates.** Even inside the guide, the supervisor's choices have limits. Three rows of the Review gates table always route to the supervisor: substantive client letters, draft filings and court-facing status. Four rows are filled in from what the supervisor chooses: the intake summary, the internal memo, the routine client letter and the research roadmap.

**Posture versus guardrails.** Posture is how much a skill produces compared with how much the student does, and a guide can adjust it. The `build-guide` skill states the boundary this way: "The guide changes posture, not guardrails." No guide can make a student skill skip the AI-assisted header, the confidence flags or the verification prompts.

**Configuration versus work product.** The guide is supervisor-facing configuration. It is not a draft for a client, and `build-guide` does not author student work product.